A logistics software company signed a Business Associate Agreement (BAA) with Anthropic some time ago. Its platform lead now wants Anthropic's newer enterprise safeguards program for a freight-routing assistant that runs on Claude Platform on AWS, and assumes that the agreement blocks the way.

That assumption is wrong for this platform. On Claude Platform on AWS, a BAA on its own doesn't keep an organization from using Enterprise Frontier Safeguards (EFS), which is in beta. The setting that does block it is HIPAA readiness: an organization with HIPAA readiness turned on can't get EFS.

The lead's check is therefore whether the organization has HIPAA readiness turned on. One combination needs extra care: a company with both a BAA and Legacy Zero Data Retention (ZDR) uses EFS in a new organization.